The DynamicWhere.ex plugin for Claude carries the complete API reference of the DynamicWhere.ex .NET library, its marketplace listing states. That reference is divided by topic, and four topics are named: queries, field-level policies, errors and the reflection cache. The division is there so that Claude reads only the part a given task needs.